`deny` and `ask` are two values of `evaluated_permission` that change how a client treats a custom tool call in Claude Managed Agents. A custom tool is one that the client's own code runs before sending back a result. When the `agent.custom_tool_use` event is evaluated as `deny`, the client neither runs the tool nor answers the call. When it is evaluated as `ask`, the client confirms the call first and runs the tool afterward. A Java client using the SDK's beta Managed Agents API makes this check ahead of any execution.